**Q: I'm finishing my clinic semester and keep thinking about the soft stuff, like my client preferring a certain language, plus the things still up in the air. Does the Claude handoff memo have room for those?**

It has a section for each. In the `/semester-handoff` memo template of Anthropic's legal-clinic plugin, "What's open" covers pending decisions, research gaps and open communications. The template's examples include "client hasn't decided whether to accept settlement offer" and "awaiting response from opposing counsel's office". The "Client relationship" section records how often you were in touch and whether by phone, email or in person. It also holds context the next student should know, such as language preference, trust-building notes and circumstances that affect scheduling, along with upcoming planned contact or appointments.